In a spreadsheet, the head of engineering at a comic-lettering tool tracks how much each programmer spends on Claude Code and sends reminders near month's end. She would like a ceiling for each person, both for coding assistance and for the team's caption-generation project.

Claude Platform covers half of that wish. Per-user monthly spend limits are supported in exactly one workspace, the Claude Code workspace. Anthropic creates it automatically when a member of the organization first signs in to Claude Code with a Claude Console account, and each member who signs in is added to it. A per-user monthly limit there can replace the reminders.

The caption-generation project lives in an ordinary workspace. Created workspaces can be assigned resource limits, but neither they nor the default workspace support monthly spend limits for individual users.